**Is prompt auditing worthwhile on Sonnet?**

*We're a Sonnet shop. I figured stale-prompt cleanup was an Opus concern. Does it do anything for us?*

It has paid off on Sonnet as well. Anthropic's support-desk evaluation included a migration from Claude Sonnet 4.6 to Claude Sonnet 5. There, the prompt audit lowered the cost per ticket while accuracy held at the same level, so the measured benefit in that migration was savings.

A prompt audit looks through a project's prompts and request code for anything written for a different model. The Claude API skill that ships with Claude Code runs it with one command:

```text
/claude-api prompt-audit
```